**I always thought only admins could link GitHub accounts to our Claude organization. Can regular members do it too?**

By default, yes. On Team and Enterprise plans, a link can come about in two ways.

The first is an Owner connection. An Owner or Claude Ship admin opens the GitHub section of the Git providers page (claude.ai/admin-settings/source-control), clicks **Connect** or **Add organization**, and installs the Claude GitHub App on an organization that they own.

The second is a member connection. When a member signs in with GitHub, Claude can link accounts which that member owns and where the app is already installed. Their personal account counts. An Owner who wants to narrow this can turn on **Only allowed accounts can be linked**.